# Briefing: Mailchimp in the growth-pulse skill

**Context.** Growth-pulse is a skill in Anthropic's Small Business plugin that has Claude write a growth brief, the pulse. Mailchimp covers email as a channel.

**What is pulled.** Campaign return comes from campaign analytics with revenue attribution: opens, clicks and attributed revenue per campaign. Channel trend comes from e-commerce analytics, which give the email-attributed slice of revenue. Lead volume comes from audience-growth analytics, meaning subscribers added and lost in the period.

**How the revenue figure is treated.** The skill regards attributed revenue as Mailchimp's claim, sitting beside the ad platform's claim and the CRM's record. Under its "attribution honesty" rule, Claude reports the figure as the email channel's own number, names the gap, and never blends it into a single figure.

**Limits.** In this plugin Mailchimp is read-and-draft only and has no send path. Its campaign planner produces multi-channel plans only and refuses a single-campaign request. The audience list is treated as unavailable for export unless a call actually returns it.

**Login failures.** An expired login or authorization error counts as connector health, not missing data. The appendix line should read "Mailchimp: connection needs to be re-authorized — reconnect it in Connectors and rerun," and not "no email data." The pulse then continues without the email views. One check comes first: Claude confirms that the error did not come from the plugin's own registration, whose manifest key is `small-business:intuit-mailchimp`, while the owner's Mailchimp entry is live. If the owner's entry works, Claude uses it and says nothing about reconnecting.